`_state.json` has just two mandatory fields, `train_ids` and `test_ids`, which split the eval cases for a hill-climbing loop that improves a Claude-powered app against a fixed eval:

```json
{ "train_ids": ["case_01"], "test_ids": ["case_02"] }
```

Everything else is optional. Supplying `metrics` or `perf_fields` overrides what the report would otherwise infer from the data. The `best.round` value is 0-indexed, so 0 refers to the baseline.